A regional sales director for an equipment supplier opens the deal records on Monday and finds them a week behind. His reps spend their days on calls and rarely type up notes afterward.

Otter, an AI Meeting Assistant that uses Claude, targets this gap. Anthropic's case study on Otter says it automatically analyzes sales calls according to established methodologies, then syncs the insights directly to CRMs (customer relationship management systems) like Salesforce and HubSpot. Because the process is automated, revenue teams stay aligned without manual documentation.

Richard Tasker, Director of Product Management at Otter, named two benefits: "That's a huge time saver and also just the value of having your Salesforce or Hubspot CRM up to date with what's going on in the deal."